For Claude Code to find a channel server from any project, the server's entry needs a full absolute path and belongs in the user-level config, `~/.claude.json`. When the config sits in the same directory as the server, a relative path such as `./webhook.ts` is used, and the entry goes in the project-level `.mcp.json`:

```json
"webhook": { "command": "bun", "args": ["./webhook.ts"] }
```

Either registration tells Claude Code how to start the MCP server that pushes events into the session, a research preview feature called channels.